The `refresh` block (`Refresh` in C# and Go) makes a create or update request for an `mcp_oauth` vault credential fail from a `limited` cloud sandbox in Claude Managed Agents (beta). The Claude API answers 403 for a key from the session's organization and for a key from another organization alike. Validating an `mcp_oauth` vault credential fails as well: 400 with the session organization's key, 400 or 403 with another organization's. Both errors already apply and do not wait for December 14, 2026.